**Q: We've got an agent on the Claude API that calls tools over several turns to investigate insurance claims. Half price sounds great, so can I just move the whole agent onto the Batch API?**

Not the loop itself. Batch API requests are single-shot: there is no mid-batch tool loop, so the back-and-forth in which the model calls a tool, gets the result and continues can't happen inside a batch.

What you can batch are the one-request steps around the agent. An initial triage or classification pass is the natural fit. Send every claim through a batch for a quick read on likely coverage, red flags and next step, then use those answers to decide which claims need the tool-using agent at all. The triage tokens bill at 50% off and are processed asynchronously within 24 hours.